An archived agent, or an organization lacking Managed Agents access, is the probable reason the first call returns 404 in the assistant-ui × Claude Managed Agents quickstart; `ant apply` reports the archived case, and adding `--force` makes a new agent. A different startup failure comes from a missing `claude-lock.json`, the file of agent and environment IDs expected next to `package.json`. It is absent when `ant apply agents environments` was never run there or did not finish, and rerunning it shows why. The app's error for that case reads `No agent ID`.